# Annotated setup: an overnight coding agent on Claude Opus 5.6

This setup runs a long coding task in a harness that compacts context automatically.

**The request (Anthropic Python SDK)**

```python
client = anthropic.Anthropic()

client.messages.create(
    model="claude-opus-5-6",
    max_tokens=16000,
    thinking={"type": "adaptive"},
    output_config={"effort": "high"},
    messages=[{"role": "user", "content": "..."}],
)
```

*Note A.* Adaptive thinking lets Claude decide how much to reason, and `high` is merely a sample effort level. An earlier version on `claude-opus-4-6` used extended thinking, passing `thinking={"type": "enabled", "budget_tokens": 10000}` alongside the same `max_tokens=16000`.

*Note B.* `max_tokens` covers thinking and response text. Should a turn end with `stop_reason: "max_tokens"`, either raise that number or lower `output_config.effort`.

**The prompt text (Anthropic's sample for compacting harnesses)**

```text
Your context window will be automatically compacted as it approaches its limit, allowing
you to continue working indefinitely from where you left off. Therefore, do not stop
tasks early due to token budget concerns. As you approach your token budget limit, save
your current progress and state to memory before the context window refreshes. Always be
as persistent and autonomous as possible and complete tasks fully, even if the end of
your budget is approaching. Never artificially stop any task early regardless of the
context remaining.
```

*Note C.* The request to save state suits how Claude's latest models handle long-horizon work. They stay oriented by advancing a few things at a time instead of everything at once, a strength most visible across multiple context windows or task iterations, where Claude saves its state and resumes with a fresh window.